Years of service logs feed an elevator manufacturer's failure-analysis tool. Its developer, now on Claude Fable 5.2, has spent an afternoon hunting for a setting that unlocks more room for input, and meanwhile keeps chopping logs into small pieces.

There is no larger size to find, and the full size needs no unlocking. The context window of Claude Fable 5.2 is 1M tokens, and that figure is the default as well as the maximum. Claude Mythos 5.2 has the identical window.

Output is a separate number: both models have a max output of 128k tokens. The developer can therefore size log batches against the 1M token window, keep splitting only the histories too big for it, and plan each generated report around the 128k output ceiling.